# Cost attribution across threads in Claude Managed Agents

A multiagent session in Claude Managed Agents consists of threads. The orchestrator, which plans the work and writes the final answer, runs in the primary thread. Each worker it spawns runs in a child thread with its own context window.

The API meters this structure itself. Every thread carries a cumulative `usage` object, and `usage.list_cost` appears at two levels, on each thread and on the session. List cost is the token cost at public list rates, and the server computes it.

The session-level figure is the total. Reading the real bill therefore takes one call in the Python SDK, through the beta namespace, and the application has no price table to maintain (`BETAS` is the beta list passed with each call):

```python
session_usage = client.beta.sessions.retrieve(session_id, betas=BETAS).usage
session_usage.list_cost  # total for the whole session
```

Dividing that total by role relies on `parent_thread_id`. It is `None` on the primary thread and set on every worker thread:

```python
threads = list(client.beta.sessions.threads.list(session_id, betas=BETAS))
primary = next(t for t in threads if t.parent_thread_id is None)
workers = [t for t in threads if t.parent_thread_id is not None]
```

The same code handles a session run by a single agent. Such a session has no child threads, so `workers` is empty.

Cumulative usage describes what a thread has consumed overall. Detail for individual model requests lives in event feeds, as `span.model_request_end` events, and its scope is narrower than it first appears. The session-level feed includes those events for the primary thread only. To inspect a worker's requests one by one, read that worker thread's own event feed.